A mobile developer named Tomás keeps pasting repository files and Microsoft 365 content into Claude by hand. He also builds on a remote machine and tests an iPhone app. His company runs Claude Desktop on third-party (3P), the deployment mode that routes inference through a provider the organization configures, and he assumes integrations are missing there.

They are included. For connectors and extensions, 3P has Microsoft 365 and GitHub connectors, local MCP, remote MCP, skills, plugins and hooks, and plugin marketplaces. MCP is an open standard, and 3P lists both its local and remote forms.

For programming, 3P includes Code, Auto mode in Code, Fast mode in Code, SSH remote Code sessions and the iOS Simulator. Tomás can look to the two connectors for his pasting, SSH sessions for the remote machine, and the iOS Simulator for his app.